**My personal instructions tell Claude to keep it casual, but our Team plan owner added a company rule about formal English. I assumed my own settings would win since they're more specific to me. Don't they?**

No. When both levels are set on a Claude Team or Enterprise plan, organization instructions (the ones Owners and Primary Owners set for everyone in chat, Claude Cowork, and Claude Code) take precedence over individual user instructions. If the organization says "Always respond in formal English" and yours say "use a casual tone," Claude responds formally.

One caveat applies: this prioritization relies on prompt-level instructions, so in rare edge cases involving directly contradictory instructions, behavior may vary. Test the instructions to confirm that they produce the results you expect.